Setting a finding aside does not reduce the approvals a pull request needs under the `pr-review-crew` quickstart from anthropics/claude-quickstarts, and a reviewer still sees the finding. What changes happens in two stages. Right away, the crew's single comment shows the finding as dismissed, with the person and their reason. From the next run, triggered by a push or a retarget, the finding is no longer among the offered fixes and no longer affects the exit code, though it stays listed as dismissed. The immediate update is the work of the workflow's dismiss job.